The platform's launch serving settings applied to Anthropic's August 2026 runs of Claude Fable 5.1 on Chartography, Surge AI's chart-reading benchmark, on Claude Managed Agents. Under them, Claude Opus 5 sometimes answered in place of Fable 5.1 after a safety stop. When Fable 5.1 ran alone, two charts per run were answered by Opus 5 after a safety refusal. When Fable 5.1 served as advisor, a model consulted by an Opus 5 executor, 4 of its 219 replies came from Opus 5, each after a production safety filter stopped the advisor's own reply.